**Unpaid Intern: a plain-file second brain for Claude**

Unpaid Intern is a plugin listed on the Claude marketplace at claude.com/marketplace/plugins/unpaid-intern. The listing's opening line calls it "a free second brain for work," and the rest of the listing explains what that phrase covers.

The plugin's raw material is what a working week already produces: meeting transcripts, docs, tickets and email. According to the listing, Unpaid Intern turns these into four kinds of output, namely a morning briefing, meeting prep, status updates, and follow-ups that carry owners and dates. All of it is kept in plain files that the user owns.

One included component shares the plugin's name and is written `unpaid-intern`. It runs what the listing describes as a portable second brain for knowledge work. One part of it is a plain-file workspace for projects, decisions, follow-ups and meeting notes. The other part is optional: live reads of tools such as mail, chat, calendar and tracker.

On access, the listing says that setup is guided and that the plugin works with as much or as little as the user's company allows. It names the two ends of that range as fully connected and chat only.

Six slash commands appear in the marketplace listing alongside the `unpaid-intern` component:

```
/briefing
/bro
/capture
/close
/connect
/debrief
```